**plan-payroll: follow-up offers**

Once the plan-payroll chain in Anthropic's Small Business plugin finishes, the skill names `/pay-the-bills` as the natural next step, since it deals with vendors while keeping the same cash picture on screen. Two nearby options are `cash-flow-snapshot`, for watching the cash position as reminders convert into payments, and `/close-month`, for when the period wraps. Claude is told to make no more than three offers and to leave out any that the owner has already declined during the session.